**I committed `"syncClaudeAiSkills": false` to our repo's `.claude/settings.json`, and Claude Code does nothing with it. Is it because managed settings say `true`?**

The file is the problem. Claude Code ignores a `false` for this key in the shared `.claude/settings.json`. The same goes for `syncClaudeAiPlugins` and `useAutoModeDuringPlan`.

For all three keys, a `false` is honored from any managed source, the `--settings` flag, `~/.claude/settings.json`, or `.claude/settings.local.json`, and it holds even when the winning managed source, the one of your organization's sources that applies, sets `true`. Move the key to one of those places.

`useAutoModeDuringPlan` carries an extra caveat: in some cases a `false` from the user or local file doesn't apply, and that key's settings entry says when.